**One key per organization whose learners you want to see**

An administrator who holds a parent organization's key might try it for Claude Academy enrollments, but the Admin API returns 404 for such a key. The working approach is to create the key in claude.ai, in the specific organization that the enrollments count toward. That organization has to be a Claude Enterprise organization. A key from any other type of organization sent to `GET /v1/organizations/academy/enrollments` produces the 400 error `this endpoint is not supported for this organization type`.